**Q: What should Claude do in the Claude Code Migration Kit when it meets a construct that nobody wrote a translation rule for?**

The CLAUDE.md of Anthropic's Claude Code Migration Kit covers this with the rule "unknown is an answer." It applies when neither the rulebook (`migration/RULEBOOK.md`) nor the gap inventory (`migration/inventory.tsv`) decides the question. Claude should translate to the most conservative representation that the target language offers, leave a greppable TODO marker, and keep moving. The batch does not stall while waiting for a decision. The file gives its reason this way: "A searchable artifact beats a stalled batch."